`/analyze`, from Anthropic's Data Analyst plugin, ends its workflow with a conditional visualization step. It applies when a chart would communicate results more effectively than a table. Claude is then told to use the `data-visualization` skill to select the right chart type, and to generate a Python visualization or build the chart into an HTML dashboard, following best practices for clarity and accuracy.